A spreadsheet add-in for small lenders explains loan formulas in cell comments. The comments can only show ordinary characters, and an explanation of compound interest arrives full of backslashes, braces and dollar signs. The developer has started writing regular expressions to clean up each reply.

Those symbols are LaTeX, a markup notation for mathematics. Claude's latest models use LaTeX by default for mathematical expressions, equations and technical explanations, so an add-in calling Claude Opus 5.6 through the Claude API should expect it. An application that prefers plain text has to say so in the prompt.

The developer can add an instruction along these lines and skip the cleanup code:

```text
Format your response in plain text only. Do not use LaTeX, MathJax, or any markup
notation such as \( \), $, or \frac{}{}.
```

The prompt can also name the characters to use, such as "/" for division and "^" for exponents.